A contracts playbook with a single "standard position" field for liability caps prompts this note from Claude:

> "Your playbook has a single cap position — consider splitting into direct/indirect/carveouts/base for more precise review."

The split gives each dimension its own position: a multiple of fees for the direct cap, a choice of excluded, capped or uncapped for indirect damages, a list of carveouts acceptable above the cap, and an acceptable definition of the cap base. The note and the four-part profile are specified in vendor-agreement-review, a skill in Anthropic's claude-for-legal repository.